**A fallback model just answered one of my continue requests. Did that start the one-hour sticky routing clock?**

It didn't. Sticky routing is the behavior where, for about an hour after a fallback, later create requests with `fallbacks` for the same conversation might skip your requested model. On Claude API message threads (beta), only a create request or a request without `thread` can trigger it by falling back. A continue request neither starts sticky routing nor uses it. The create request you send next can start it if that one falls back too. Separately, sticky routing doesn't apply at all when your organization or workspace uses zero data retention or customer-managed encryption keys.